A student who wants to trace how a case developed over several semesters needs older records to look at, and so does a clinic that wants an account of its case transitions. Claude for Law School Clinics, the legal-clinic plugin in Anthropic's claude-for-legal repository, meets both needs through its retention practice: the end-of-semester handoff memos in the `handoffs/` directory remain on disk once the semester is over.